**`budget_reached` with nothing left waiting**

`budget_reached` is the stop reason a Claude Managed Agents session (beta) reports when idle at its budget. Raising or removing the budget starts work only if something paused at the budget is still waiting: a dynamic workflow run, a thread, or an unread ending notice, which tells the agent a run has ended. A notice held by your interrupt doesn't count. When nothing qualifies, the update starts nothing, and the session sends a new `session.status_idle` without `budget_reached`.